Copying the number 2000 from Anthropic's Python demo into production would make a Claude API application compact far earlier than a larger input budget requires, since that figure exists only to make a short conversation compact. The threshold should sit near the real input budget. It is compared with input plus output tokens, as the reply just received gets resent next time:

```python
conversation_tokens = response.usage.input_tokens + response.usage.output_tokens
```

The threshold constant is `COMPACT_AT_TOKENS`, from the keep-tail compaction example (beta `compact-2026-09-04`).